# Okta, Entra and PingFederate compared for the Claude apps gateway

The Claude apps gateway reads a developer's claims from the id_token, the identity token that the identity provider (IdP) issues. Two failures come from what the IdP leaves out.

**No email at sign-in.** With `allowed_email_domains` configured, an id_token lacking `email` is rejected with `id_token missing email claim`. When that setting is absent, the session is created with no email.

**No id_token at refresh.** If the IdP accepts the refresh token but sends back no id_token, the gateway asks the userinfo endpoint for the claims. Should that endpoint reject the refreshed access token, the gateway answers `temporarily_unavailable`. Claude Code holds on to the refresh token but can't renew, so `Cloud gateway session expired` recurs every `session.ttl_hours`. The log shows `refresh failed` and `invalid_token`, with `(at userinfo_no_id_token, …)` added from v2.1.260.

| IdP | Missing email | Missing id_token on refresh |
| - | - | - |
| Okta | Custom authorization server: add `email` to ID-token claims. Org authorization server: set `oidc.userinfo_fallback: true` | Set `oidc.scope_on_refresh: true` (gateway v2.1.260 or later), which requests `openid` again |
| Entra | Add `email` as an optional claim on the app registration | Set the same key |
| PingFederate | Enable an OpenID Connect Policy that emits `email` | The key has no effect. Enable **Return ID Token On Refresh Grant** under **Applications > OAuth > OpenID Connect Policy Management** |

For other IdPs that still omit the id_token, check whether userinfo accepts access tokens issued by a refresh. A higher `session.ttl_hours` works as a stopgap, with a deprovisioning tradeoff.